`[]anthropic.BetaTool` is the slice that gathers an MCP (Model Context Protocol) server's tools for the beta tool runner in the Claude API's Go SDK. The slice is filled by ranging over `session.Tools(ctx, nil)` on a connected MCP session, converting each item with `mcp.NewBetaTool`, and appending the result. The loop tests an error in two places: once for the iterator and once for the conversion.

```go
var tools []anthropic.BetaTool
for mcpTool, err := range session.Tools(ctx, nil) {
    if err != nil { log.Fatal(err) }
    tool, err := mcp.NewBetaTool(mcpTool, session)
    if err != nil { log.Fatal(err) }
    tools = append(tools, tool)
}
```